Nine tool entries are listed for Claude when it reviews a GitHub issue in the Claude Cookbooks repository. Shell access appears as five GitHub CLI patterns: `Bash(gh issue view:*)`, `Bash(gh issue list:*)`, `Bash(gh issue comment:*)`, `Bash(gh issue edit:*)` and `Bash(gh issue close:*)`. Alongside them come Read, Glob and Grep, plus AskUserQuestion, which the command uses to ask for the user's approval. All nine make up the `allowed-tools` field in the frontmatter of `.claude/commands/review-issue.md`, the review-issue command in anthropics/claude-cookbooks.